An infrastructure engineer is moving her company's chatbot from Anthropic's own API to a cloud provider, with Claude Opus 5.5 as the model on both sides. She wonders whether the invisible signal in generated text disappears after the move. It stays. Claude's text watermark, an imperceptible mark woven into generated text, is applied at the model level. All text generated by a supported model carries it, no matter which Claude product or surface the text comes from. Supported Claude models accessed through AWS, Google Cloud, or Microsoft Foundry carry watermarks too, and Claude Opus 5.5 supports text watermarks on both first-party surfaces and these cloud partners. File marking with Content Credentials (C2PA) follows a different rule, since it applies only where a platform offers Claude's file generation features.